**`items.sources.instructions`**

`items.sources.instructions` is the one member of the `sources` block that is an Attributes List in the Anthropic Terraform provider's `anthropic_beta_claude_tag_slack_channels` data source; the other five members have the type Attributes. It names every settings level (the channel or a level above it) that contributes text to the channel's `instructions` setting. The levels appear broadest first, in the order their text is joined. When no level contributes text, the list is empty.

```hcl
output "instruction_levels" {
  value = data.anthropic_beta_claude_tag_slack_channels.example.items[0].sources.instructions
}
```